**Design note: four blocks in Claude Code and where each comes from**

Teams that use Claude Code meet several refusals that look alike but have different origins. Knowing the origin tells you what to change and how much to rely on the block.

**A setting.** `permissions.blockWritesOutsideWorkingDirectories` stops writes to paths outside the session's working directories. One of its messages is `<path>: Writes outside the working directories are blocked (permissions.blockWritesOutsideWorkingDirectories)`. The setting has a second effect: as long as it is on, Claude Code's own settings files are closed to writes too, which produces `Writes to Claude Code settings files are blocked while permissions.blockWritesOutsideWorkingDirectories is on`.

**A mode.** In auto mode, an edit can fail with `This edit changes the frontmatter of a protected file`. When the failure repeats, make the frontmatter change in the protected file by hand.

**An organization policy.** An organization can disallow sending files to claude.ai connectors. Claude Code then shows `No file was sent: an organization policy doesn't allow sending files to claude.ai connectors` or `Your organization's settings don't allow sending files to connectors`.

**A check on the call itself.** Claude Code can decline a call with `This call was refused: it, or a script it names, holds or reads the account's email address`. The check covers both the call and any script that the call names. Asking Claude to try again without the address clears it. This refusal isn't a security boundary, so a design should not count it as a control that protects the address.